Thousands of requests for multiple-language support prompted one education company to serve students well outside the US, in an expansion that its CEO, Esan Durrani, described as organic. "We knew we had to serve these students," he said in Anthropic's case study. Learning is supported in more than 20 languages on the company's Claude-powered platform, StudyFetch.